**Extending a restricted CMEK key to one more Claude workspace**

An administrator wants another Claude workspace to start using an AWS KMS customer-managed encryption key (CMEK) whose policy already names its allowed workspaces. The work begins in the key policy and ends at the workspace. First, copy that workspace's compartment ID and add it to the policy's `kms:EncryptionContext:anthropic:compartment_uuid` list. After that edit is saved, attach the key to the workspace.